**Knowing what came out of an unattended task**

Hannah, an engineering manager, starts several tasks with `claude --bg` before a day of meetings: a bug fix, a cleanup and a question about how billing retries work. She appends "tell me what you did and where to find it" to every prompt so that she won't have to scroll through transcripts.

Claude Code background sessions already finish that way. Whatever the task, Claude ends the job with a report that says what it did and where the work is. The location takes one of four forms: a path, a branch, a pull request, or the answer itself.

Hannah's code tasks might point her to a branch or pull request, while her question can close with the answer. She opens each session from agent view, the research-preview screen started with `claude agents`.